**Where's the thread-specific error name? My `except` block only shows an API status error.**

It sits inside the error body, at `error.details.error_code`. For message threads (beta) on the Claude Messages API, that field carries values such as `thread_not_found` or `thread_unsupported_request`, and your recovery logic branches on it. With the Python SDK, catch `anthropic.APIStatusError` and read `e.body`. Avoid chaining square brackets directly: `e.body` may not be a dict, and any of the nested keys can be absent.

```python
def error_code(e: anthropic.APIStatusError) -> object:
    body = e.body if isinstance(e.body, dict) else {}
    return ((body.get("error") or {}).get("details") or {}).get("error_code")
```

When no code is present, this function returns `None` instead of raising inside your error handler.